**Pull request: make `eval/run-eval.mjs` record raw data only**

*Context.* This JavaScript runner feeds the report of an eval hill-climbing loop (`/claude-api hillclimb`), which reruns our Claude-powered app on a fixed eval after each change. The runner had taken on work that belongs to the report builder.

*Changes*

1. **Removed averages and the scores grid.** The report builder recomputes aggregate stats from `results.jsonl` and derives `trajectory/scores.tsv` itself. The runner now stores per-case facts such as `grade`, `model` and `usage`.
2. **Removed cost arithmetic.** A row's cost is its `model` × `usage`, with `judge_model` × `judge_usage` added when those keys exist. The full viewer derives `cost_usd` that way, so the runner doesn't need to.
3. **`model` now comes from the response.** We used to copy it from config. Taking it from the response means a model swap can't carry a stale rate into the cost.
4. **Rows are appended per case.** Previously everything was written at the end, so a crash threw away finished work. Each case-and-rep line now goes to `results.jsonl` as soon as that case completes.
5. **`summary.json` is a header again.** It used to hold mean scores, which don't belong there.

A row after this change:

```json
{"prompt_id": "case_17", "rep": 0, "prompt": "...full prompt text...",
 "grade": {"pass": 1}, "model": "claude-opus-5-6",
 "usage": {"input_tokens": 1200, "output_tokens": 480}}
```

The variant's `summary.json` after this change:

```json
{"description": "Enable web_search tool", "target": "tools"}
```

All of its fields are optional. `target` accepts `system_prompt`, `skill`, `tools` or `code`, and a `suspicious` note such as "val lift not replicated on a second seed" can be added when a result looks doubtful.